**Checking which login files commands can read in Claude Code**

A user who wants to know whether files are open to commands, or which login files those commands are able to read, can get both answers inside Claude Code. The January 6, 2027 release, version 2.1.361, added this information, with the readable login files identified by name. The command that shows it is `/sandbox`.